**Streaming and non-streaming code paths: same logic for finding the unfinished block?**

*Our wrapper supports both modes against the Claude API, with the Resumable Messages beta enabled. I'd like to share one function.*

The two modes report the block differently, so the detection step needs a branch. A non-streamed paused response lists the unfinished block, from its start, in the `incomplete_content` field. A stream doesn't fill that field. It flags the block on its closing event:

```sse
event: content_block_stop
data: {"type": "content_block_stop", "index": 1, "incomplete": true}
```

When your own code parses the events, leave the flagged block out of `content`. The SDK's streaming helpers handle this for you by moving the incomplete block from `content` to `incomplete_content`, which matches how the non-streamed response divides its blocks.